`small-business/shared/quickbooks-report-traps.md` is a shared file of the Small Business plugin in Anthropic's knowledge-work-plugins repository on GitHub. It documents seven ways in which a QuickBooks tool will hand back a number that looks confident and is wrong. The file sets its own scope broadly: every skill in the plugin that calls any QuickBooks tool, whether for reports, aging or payroll, must apply every rule it contains.